The tax-season-organizer skill's 2024 year-end 1099 example, from Anthropic's Small Business plugin, includes a "Payment processor note (PayPal)." The note states that PayPal issues its own tax form, a 1099-K, to contractors receiving USD 600 or more in goods & services payments. It names two sample contractors, Jenna Torres and Northwind Design, and does not decide their case. The accountant is asked to confirm whether a 1099-NEC is still needed for them or whether PayPal's 1099-K covers the reporting obligation.